**The Claude Tag API: beta status and eligible organizations**

The Claude Tag API lets an organization's own systems change and audit Claude Tag's settings for Slack channels and workspaces, where Claude Tag is Claude working as a teammate in Slack. Eligibility is narrow: only Claude Enterprise organizations have access. The API is also in beta, so every request carries the beta header value `experimental-claude-tag-2026-10-21`. The SDK and the `ant` CLI send that value automatically.